**Sessions in a commerce-agents service**

A shell is the code around a shopping or merchant agent that receives requests and delivers the agent's events. When the `/scaffold-commerce-agent` command (commerce-builder plugin, `anthropics/commerce-agents`) builds the shell as a service, it copies `examples/demo_common/sessions.py` and three functions from `host.py`: `build_app`, `append_user_turn` and `stream_turn`.

The app's own session store is reached through a subclass of `SessionStore` that overrides six storage methods: `read_state`, `write_state`, `read_messages`, `write_messages`, `delete` and `session_ids_for_user`. Of these, `write_state` must be a compare-and-set on the version. Expiring old sessions is the store's job.

Persistence happens at two points. The request dependency writes the record back as the request ends, and `stream_turn` writes it back as the stream ends. Route code therefore has no `save` call. The exception is code that holds a record outside any request, a fan-out or seeding for example, which calls `save` on its own.

Routes are written by the service. Session start hands the principal to `SessionStore.start`, and that is the line authentication replaces. Chat streams the turn's `AgentEvent`s through `to_sse`. Memory routes come from `install_memory_routes` in `demo_common/memory.py`. A merchant agent adds apply and discard, done as `change_action` does them. The files `storefront.py` and `merchant.py` remain in the reference, because most of their content serves the demo web apps.

Until the subclass replaces it, the reference `SessionStore` keeps its data in one process's memory, as do the mock backends' carts and `ChangeLedger`. A second worker would silently divide sessions and carts between processes, so the service runs one worker until a real session store, cart service and change store take over.